**Q: Exact scope list per role in the Zoom plugin's RBAC example?**

The example `ROLES` object in the Zoom plugin's authorization-patterns reference (anthropics/knowledge-work-plugins repository) assigns OAuth scopes to four roles. It is a role-based access control pattern for your own backend, not Zoom's internal mechanism.

| Role | Scopes |
|---|---|
| `admin` | `user:read:admin`, `user:write:admin`, `meeting:read:admin`, `meeting:write:admin`, `recording:read:admin`, `recording:write:admin`, `account:read:admin`, `account:write:admin` |
| `manager` | `user:read:admin`, `meeting:read:admin`, `meeting:write:admin`, `recording:read:admin` |
| `user` | `user:read`, `meeting:read`, `meeting:write`, `recording:read` |
| `viewer` | `meeting:read`, `recording:read` |

Only `admin` holds account scopes or a recording write scope. The `manager` role writes meetings but only reads users and recordings, and `viewer` holds no write scope at all.